# Briefing for repository administrators: Claude Security in GitHub Actions

**Subject.** The Claude Security plugin for Claude Code, from the `anthropics/claude-plugins-official` repository, can scan code for vulnerabilities as a GitHub Action. Four matters fall to whoever administers the repository or organization.

**Push access.** The action belongs only in repositories where everyone able to push is trusted. A pull request's text can steer the scan, and its code can be run by the scan. Push access also lets a person edit the workflow, use the model credential that the workflow holds, and pass the check.

**Key placement.** When the credential is a Claude API key, it is created in the Claude Console. The plugin's CI documentation recommends a standalone workspace devoted to this job, with a monthly spend limit, in preference to the Default Workspace. The workspace has to be selected in the key's form. An unscoped key is not limited to one workspace, and the job rejects it with HTTP 400. The key is saved as the repository secret `ANTHROPIC_API_KEY`, found under **Settings** → **Secrets and variables** → **Actions**.

**Allowed actions.** An organization that permits only listed actions must also allow these three:

- `anthropics/claude-code-action`
- `oven-sh/setup-bun`
- `actions/upload-artifact`

**Visibility.** Results are published as a pull request review or in a job summary. On a public repository, either one can disclose a vulnerability that is still live. The documentation's advice, where that is a concern, is to scan locally and not in CI.